The operations lead at a warehouse wants low-stock alerts to land in the team's Zoom chat. She doesn't want them to look as if she or any coworker typed them; they should clearly come from an automated sender.

Zoom's Chatbot API, the bot-level option, fits this. The partner-built Zoom plugin in Anthropic's knowledge-work-plugins repository has a team-chat skill, which says to use client credentials as the auth model when messages or actions should appear as a bot. The typical endpoint for sending a bot message is:

```
POST /v2/im/chat/messages
```

This differs from the user-level Team Chat API, which uses User OAuth (authorization code) and typically sends through `POST /v2/chat/users/me/messages`. Since her alerts should carry the bot's identity, her developer builds on client credentials and the bot endpoint.